Reading a fresh draft, an employment lawyer at a hotel group finds blanks where she expected case names supporting her position. She had hoped that the drafting tool would fill in some authority to make the letter look stronger.

Those blanks are deliberate. The `/demand-draft` skill in the litigation-legal plugin of Anthropic's claude-for-legal repository does not research citations. Where legal authority is needed, the placeholder stays as it is:

```
[CITE:___]
```

If she provided authorities in the demand intake, the completed record that the draft is built from, the skill has Claude use them. Otherwise the spots remain blank. The skill states its reason in one line: "Inventing cites is malpractice exposure."

Her next step is her own research. The skill also treats every citation, including those she supplied, as unverified until a human runs it through a citator before sending.